Sizing an AI governance practice takes a few light questions. Is AI used in decisions that affect customers or employees? Who handles vendor AI relationships? Does the company have a model card or system card practice? Does it fine-tune or train models, or just consume AI from third parties? Who experiences the AI, and is it generative, classification, recommendation or automation? Anthropic's ai-governance-legal plugin raises these topics in its cold-start interview regardless of whether the user chose to populate the system inventory.